If a developer's key is a service account key or a personal key, and its scope is the organization, each Claude API request has to name a workspace. In the Anthropic Python SDK, the workspace can be chosen per request through an option that the SDK offers. The workspace ID travels in the header called `anthropic-workspace-id`. Among the other ways to authenticate is Workload Identity Federation.